Two new salespeople start on Monday at a furniture brand that sells to retailers through Shopify and uses the Velocity app. Before then, Marcus, the sales director, has to enter them in the system, give them access, hand each one a set of accounts and settle how they will be paid for orders.

Each of those steps appears among the listed uses of Velocity for Shopify, a plugin in the Claude marketplace. The plugin is used to add and update sales reps, which covers both the new hires and later changes to their details. It gives reps access to the Rep Portal. It assigns customers and companies to reps, which establishes who owns each account. It also sets up commission programs. Velocity itself, a Shopify app for B2B brands that sell through reps, calculates commission on every order, according to the listing.